Amazon Bedrock, Google Vertex AI and Microsoft Foundry can each be used with OIDC authentication when Claude Code runs in a GitHub Actions workflow. Every provider has its own switch, which is optional and starts at `'false'`: `use_bedrock` for Amazon, `use_vertex` for Google and `use_foundry` for Microsoft. These switches are inputs of the Claude Code Base Action.